An analytics startup's agent cleans spreadsheets sent in by strangers. The developer flipped on one switch so that library downloads would work, believing it opened only a registry or two.

The switch is `allow_package_managers` in Claude Managed Agents (beta), spelled `allowPackageManagers` in Java and PHP and `AllowPackageManagers` in C# and Go. On a cloud environment with `limited` networking, it opens the package manager hosts to code in the sandbox. Those hosts include every repository and path on `github.com`, `gitlab.com` and `bitbucket.org`. Anyone can publish content there, and sandbox code can upload files there.

This matters for an agent reading untrusted spreadsheets, because a prompt injection could use any reachable host to copy files out. The recommended value is `false`, unless the environment's `packages` setting lists packages, which requires `true`. An agent that installs packages while running should have only its needed registry hosts in `allowed_hosts`.